**Q: We just registered a domain for our rebrand, but our Claude Linked billing app is already In review. Can I switch the homepage now and do the DNS proof as part of that edit?**

No. Wait until the review ends. For Linked billing apps (part of Claude Platform OAuth, in beta), the Claude Console accepts an edit during **In review** only if the homepage and every redirect URI that isn't local are already on domains your organization has proven. A fresh, unproven domain fails that test, so the Console refuses the change, and it doesn't offer a **Prove your domain** step to fix it. An app in **Testing** is treated more loosely: the Console checks it for proven domains only at the moment you publish.